**Q: Claude seems to have gone quiet in one of our Slack channels and ignores messages that don't tag it. How do I find out what's going on?**

Post this in the channel:

```
@Claude !status
```

The Claude Code 2.1.292 release (October 6, 2026) improved this command for Claude Tag, which is Claude in Slack. When used in a channel, `@Claude !status` was changed to say when Claude has stopped reading the channel's untagged messages, meaning those that don't mention Claude. It also gives the reason Claude stopped, and it explains that an @-mention starts Claude reading again. So the status reply gives you the cause, and mentioning Claude in the channel gets it reading once more.